`k12-lesson-plan-creation`, one of the agent skills in anthropics/k12-teacher-skills, tells Claude to verify every computation by working it. Answer keys, worked examples and any quantitative chain the lesson builds on, such as an energy pyramid's levels, a ratio table's entries or a coin total, must produce the numbers that the materials state. The skill also requires teacher notes to read as finished sentences, and a predicted error to name one specific wrong answer that a real student would produce.